An MCP server URL is routed through an MCP tunnel when the URL's host is a subdomain of the tunnel's hostname. Anthropic assigns that hostname, and it looks like `a1b2c3d4.tunnel.anthropic.com`. To find it, read the `BetaOrganizationTunnel` object that describes the tunnel, which the Claude Admin API returns from its deprecated beta Archive Tunnel endpoint. The hostname is stored in the object's `domain` field.